"Back to Individual Contributor (IC)" is a webinar that Anthropic listed on its claude.com site as part of the Guest Lecture Series on Engineering Leadership. It was scheduled for December 17, 2026, from 5:00 to 6:00 PM PT. An individual contributor, abbreviated IC, is an engineer who works without managing a team. The listing carries a disclaimer about the guest speaker: "The speaker's views are their own and don't represent Anthropic."